**How to run the pull request review crew in CI**

The pr-review-crew quickstart in the GitHub repository anthropics/claude-quickstarts is a group of Claude agents that finds bugs in a pull request, proves each one with a failing test, fixes it and leaves one comment. A person decides what merges. The quickstart ships a workflow, `ci/review.yml`, that runs the crew on each pull request that's ready for review. To install it:

1. Copy `ci/review.yml` into `.github/workflows/` in your repository.
2. Put the pr-review-crew folder in `tools/pr-crew/` on your default branch. Leave out `tinyshop/`, which is the demo shop, and `tests/`.
3. Store your Anthropic API key as the secret `ANTHROPIC_API_KEY`.
4. Read `ci/README.md`, which says what your repository must set.
5. Begin in observe mode, and read every comment the crew leaves before you turn on its fixes.

Step 3 carries a warning from the quickstart's README. Anyone who can push a branch can edit the workflow in their own pull request. The README offers two ways to handle that: keep the key in an environment with required reviewers, or use a key that has a low spend limit. Choose one before the workflow first runs.

Step 5 is also the README's advice. The demo's comment shows what observe mode looks like, in a line about who should approve the change: "Observe mode: this is what the crew would ask for, and it asked no one."